**New admin here. I see traffic to strange-looking subdomains of `claudemcpcontent.com` when staff use Claude. What is that?**

That traffic comes from interactive widgets. Claude Desktop and claude.ai display some tool results inside a conversation as an interactive widget. MCP Apps, which some connectors provide, are one example of such widgets. The widgets load from generated subdomains of `claudemcpcontent.com`, which is why the hostnames in your logs look unfamiliar. To let them load, allow `*.claudemcpcontent.com` and keep the wildcard. Should you decide to block the domain, the remainder of Claude Desktop and claude.ai carries on working, and those widgets don't load.